**When should my pagination loop stop?**

*My script for the Claude Compliance API's Artifact listing quits as soon as a page comes back empty or smaller than the limit. That's the normal convention, right?*

Not for `GET /v1/compliance/apps/code/artifacts`. Pages can be short or completely empty while `next_page` is still set, so your loop may end early. Stop only when `next_page` is absent. The `has_more` boolean reports whether `next_page` is set, and it can be true even when the following page turns out to be empty.

To fetch the next page, send the `next_page` token as the `page` query parameter:

```bash
curl "https://api.anthropic.com/v1/compliance/apps/code/artifacts?page=cGFnZV90b2tlbl9leGFtcGxlXzE3MzQ1Njc4OTA=" \
    -H 'anthropic-version: 2026-10-21' \
    -H "Authorization: Bearer $ANTHROPIC_COMPLIANCE_API_KEY"
```

Treat the token as an opaque string. Don't parse or interpret it, because its format may change without notice.